A new model arrives, traffic changes over a quarter, or someone rewrites the prompt: each of these calls for measuring a Claude app again with the same inputs, runner and grader. If the eval can't be rerun at those moments, it isn't useful. To keep it rerunnable, the last stage of the `/claude-api build-eval` workflow asks how to preserve it, and the recommended answer is a commit to the repo.